Litigation discovery can leave a legal team with a very large pile of documents to examine, and due diligence and contract analysis put the same premium on efficiency. Working through such a set by hand can take a long time and cost a great deal. Significantly lower review time and expense are the reason to bring in Claude, Anthropic's large language model, for rapid processing and summarization of documents at that scale.